The new prompt for a hotel concierge assistant cut its error rate, yet the manager who skimmed the eval report concluded that the change was a step back. The colour scale had treated the larger error rate of the old version as the good result.

In the claude-api skill's full eval report viewer, built by `build-report.mjs`, metrics where a smaller value is the goal should read that way. Latency, cost and error rate are all lower-is-better. If the Summary chart or the colour scale implies higher-is-better for one of them, the reader's first impression is backwards.

The developer can catch this by opening `report.html` before sharing it and checking the direction of each such metric. The fix goes in `_state.json` or the runner's `grade` output, followed by a rebuild of the report from `.claude/hillclimb/<flow>/`.